While tidying permissions in Google Cloud KMS, the developer of a recipe-planning app removed Anthropic's access to the key attached to her Claude Platform workspace. She now wonders whether the stored data is lost or only locked.

Her key is a customer-managed key (CMEK): she holds it in her own key management service, and Anthropic encrypts the workspace's data with it. Enterprise Frontier Safeguards, in beta, is one way to get such keys. After a CMEK is revoked or disabled and stops working, Anthropic is unable to decrypt whatever that key protects. The condition lasts until the customer re-enables the key or gives Anthropic access to it again. Revoking or disabling doesn't delete data.

Since she revoked access, her fix is to restore Anthropic's access to the key. Had she disabled the key, she would re-enable it.